After writing a prompt for a Model Context Protocol (MCP) server, a developer needs a way to try it out. The procedure is to choose the prompt from a Prompts tab and fill in whatever required parameters it has; a prompt that declares `doc_id`, for example, is given the id of a document. The tool that provides this Prompts tab is the MCP Inspector.